To take a service account out of one of an organization's workspaces through the Claude API, an administrator sends a `DELETE` request to `/v1/organizations/workspaces/{workspace_id}/service_accounts/{service_account_id}`. The object being deleted is the membership that links that service account to that workspace. This operation belongs to the beta organization endpoints and is called Delete Service Account Workspace Member. It authenticates with an `org:admin` OAuth access token, rejects archived workspaces with a 400, and cannot end a service account's implicit membership in the default workspace.